Titles and dates fill the PDF bundles that a shipping broker's export tool produces, yet the conversations themselves are missing. The tool makes only one kind of request.

Exporting claude.ai chat content through the Compliance API (Claude Enterprise only) is a two-step job. List chats, at `GET /v1/compliance/apps/chats`, pages through metadata. Get chat messages, called once per chat ID, then supplies the messages, attached files and inline artifacts, which are structured documents Claude generates inside a chat.

```bash
curl --fail-with-body -sS \
  "https://api.anthropic.com/v1/compliance/apps/chats/claude_chat_01H5CWunD7RpVJ5bHa8RCkja/messages" \
  -H "x-api-key: $ANTHROPIC_COMPLIANCE_ACCESS_KEY" \
  -H "anthropic-version: 2026-10-21"
```

The tool should substitute each `id` from the list response into that path. The Compliance Access Key needs the `read:compliance_user_data` scope for both steps.